`VideoPlayerComponent` renders the video stream of an individual participant in `@zoom/videosdk-react`, the React SDK for the Zoom Video SDK. The participant is given through the `user` prop. It is not used on its own: every instance must be wrapped in `VideoPlayerContainerComponent`, which is the required container for video players.

```tsx
const participants = useSessionUsers();

<VideoPlayerContainerComponent style={{ width: '100%', height: '400px' }}>
  {participants.map(participant => (
    <VideoPlayerComponent key={participant.userId} user={participant} />
  ))}
</VideoPlayerContainerComponent>
```